**Q: I've been avoiding background subagents in Claude Code because anything needing permission gets auto-denied. Is there a workaround?**

You no longer need one. Auto-denial was the older behavior, and Claude Code 2.1.186 (June 22, 2026) changed it. Background subagents, the agents that Claude launches to run while the main session keeps working, began surfacing their permission prompts in the main session.

The dialog shows which agent is asking, so you can tell requests apart when several agents are running. Pressing Esc denies just that tool. If background subagents still get denied without a prompt reaching you, run `claude --version` and check whether your install is older than 2.1.186.